**Storing code-added context with its message**

Code-added context is anything an application inserts into a message before sending it to the Claude API, such as a text block announcing the current branch. It must be stored together with that message. If it isn't, the next request sends something different before the same thinking. On models with preserved thinking, such as Claude Opus 5.6, a changed earlier message can make later thinking invalid and fail the prefix check.